**Q: Two beginner questions about Claude Code: how do I see what I can use in my session, and how do I report a bug without leaving the terminal?**

Type `/help` for the first. It's the built-in command that lists what's available in your current session.

For the second, use `/feedback`, which files an issue straight from the terminal. It's an alias for `/bug`, so both names lead to the same command. Know what a report includes before you submit one: sending it with `/feedback` passes that conversation to Anthropic, including any code in it, and Anthropic may use the feedback to improve its products and services.